**Q: I came across a folder called `skills/` in Anthropic's claude-cookbooks repo. What is it for, and who is supposed to use it?**

The `skills/` directory of the GitHub repository anthropics/claude-cookbooks holds the Skills cookbook, a set of Jupyter notebooks that demonstrates Claude's Skills feature. Skills are organized packages of instructions, executable code and resources that give Claude specialized capabilities for particular tasks. The cookbook's CLAUDE.md describes its subject as document generation: producing Excel, PowerPoint and PDF files through Skills. Its intended readers are developers who are learning to integrate Skills into their own applications.